**Strict tool use alongside `tool_choice` `auto`**

Strict tool use is the Claude API feature that keeps tool inputs valid against their schema. On a Claude model that doesn't support forced tool use, and so rejects `tool_choice` types `any` and `tool`, it pairs with `auto` to replace a forced call whose purpose was schema-valid input. Steering Claude toward one particular tool is a separate step: request that tool in a `user` message, then check that Claude actually called it.